**Q: Surely applying more policies to a user can only make things stricter? I want to switch our Claude apps gateway to `policy_mode: layered` without a big review.**

That assumption is unsafe: layered policies can combine into looser rules than any one of them grants alone. Suppose the `match: {}` catch-all sets `sandbox.enabled: true`, one group's policy sets `permissions.allow: ["Bash"]`, and a second group's policy sets `sandbox.enabled: false`. Someone in both groups ends up with `Bash` allowed and the sandbox switched off. To fix that case, move the policy that allows `Bash` to the first position and copy the catch-all's entire `sandbox` block into it. A block such as `sandbox` comes whole from the first-listed matching policy that sets it. Layered mode requires Claude Code v2.1.316 or later on every gateway replica.